**Pairing a result grader with a `tool_used` or `tool_order` grader**

In a Claude Code plugin eval, `tool_used` and `tool_order` graders examine the steps Claude took during a run. A case gives a stable signal when one such grader is paired with one grader on the result, for instance the final message or a file Claude produced. The result grader shows whether the answer was right, and the step grader shows whether the plugin produced it. This step grader for `claude plugin eval` passes when the named skill was invoked:

```markdown
---
type: tool_used
tool: Skill
input_match: '"skill"\s*:\s*"(?:[\w-]+:)?your-skill-name"'
---
```